**Onboarding note: what a new teammate should know about sending PDFs to Claude**

Skip the search for a setting that enables PDF input, because none is needed. PDF support, which lets Claude work with the text, charts, pictures and tables in a document, is always on in the Messages API and always on in Managed Agents. Model choice is open too: every Claude model processes PDFs.

Differences show up at the platform level, and they concern the *source*, meaning the way a `document` block supplies its file. A base64 source embeds the encoded PDF in the request. A `file_id` source points to a PDF uploaded earlier with the Files API.

Learn this short list first. Three platforms take base64 sources and nothing else:

- Amazon Bedrock
- Amazon Bedrock (bedrock-runtime)
- Claude Models on Google Cloud (Google managed)

Code aimed at any of them has to encode the PDF and carry it inline.

Microsoft Foundry has a different rule. It offers PDF support for all models through the Messages API, but a `file_id` reference requires a Hosted on Anthropic deployment. Confirm the deployment type before writing code that refers to uploaded files there.

If your work runs on Managed Agents, four platforms list PDF support as available for all models: the Claude API, Claude Platform on AWS, Claude Models on Google Cloud (Anthropic managed) and Amazon Bedrock. The Bedrock restriction carries over, so Managed Agents on Amazon Bedrock also accepts PDFs only as base64.